**How to investigate a missing Claude Approvals check as an Owner or Claude Ship admin**

Claude Approvals reports, as a check on a GitHub pull request, whose approval is still needed. If it's unable to run, the pull request may show neither a check nor a comment. Some causes sit in organization settings, and an Owner or Claude Ship admin of the Claude organization is the person to look at them.

1. Confirm that the Claude organization qualifies for Approvals.
2. Open **Organization settings > Git providers** (claude.ai/admin-settings/source-control). Verify that the Claude GitHub App can access the repository and is linked.
3. Open **Organization settings > Claude Ship** (claude.ai/admin-settings/claude-ship). Look at the **Approvals** column and the **Approve** row to see whether Approvals is turned off.
4. Read any comment that Claude left on the pull request. If it says "More than one Claude organization is connected to this GitHub account", an Owner or Claude Ship admin of the Claude organization that should run Approvals clicks **Connect** next to the repository's GitHub organization, on the same Claude Ship page. A commit then has to be pushed.
5. Ask an owner of the repository's GitHub organization or enterprise whether it restricts access by IP address. GitHub refuses Approvals' requests from an address that isn't on the organization's IP allow list, and that refusal can leave no check or comment. If access is restricted, ask the GitHub owner to allow all of Anthropic's outbound addresses. Once they're allowed, push a commit to the pull request.